# Design note: organizing a BigQuery reference Agent Skill

This Agent Skill answers questions about company data in three areas: revenue, sales pipeline and product usage. The design goal is progressive disclosure, meaning that Claude loads just the material that a given request requires. That behavior comes from the filesystem-based model of Skills, in which Claude navigates a directory and reads files selectively.

**Structure.** The `bigquery-skill/` directory holds a `SKILL.md` overview that points to three files in `reference/`: `finance.md` for revenue metrics, `sales.md` for pipeline data and `product.md` for usage analytics.

**Why split by domain.** Directories organized by domain or feature are easier for Claude to discover. A layout of `docs/file1.md` and `docs/file2.md` was rejected because those names reveal nothing about content. The same rule would favor `form_validation_rules.md` over `doc2.md` in a forms Skill. All pointers use forward slashes, as in `reference/finance.md`, and never backslashes.

**Why the references can be thorough.** A bundled file carries no context penalty until it is accessed. Each domain file can therefore be comprehensive, and large datasets or extensive examples can sit beside it.

**Expected path for a revenue question.** Claude reads `SKILL.md`, sees the pointer to `reference/finance.md`, and uses bash to read only that file. The sales and product files remain on the filesystem and consume zero context tokens.

**Acceptance check.** The layout is tested with real requests to verify that Claude can find its way through the directory.